Omar runs infrastructure for a small game studio. He switched off saving files from the build server in Claude Desktop, expecting that to keep developers and Claude out of an old archive folder. A developer then opened a file from that folder and had Claude summarize it.

Omar had set `remoteFileDownloads` to `none`. In Claude Desktop 5.1231.0 or later, that value lets users download no files from an SSH host or from a Code session in WSL. It isn't a security boundary: in Claude Desktop, users can still open the files that they can't download, and Claude can still read them.

To limit which files a user can reach, Omar reviews the SSH user's rights on the host and removes that account's access to the archive folder. He can keep `none` for its actual purpose, which is stopping downloads to devices.